An architect at an events-ticketing company has confirmed that her tests cover handoffs between agents. She still wants a checklist of what else might go wrong when specialists are absorbed into the main agent.

The baseline step of Anthropic's single-agent-loop-kit supplies one. Claude fills a "Break map" table in `PLAN.md`, writing for each break the tasks that would notice it, or "none". Beyond a dropped handoff, the commonest break, it lists eight others: lost rule, shortcut, wrong pick, unwanted write, lost thread, unhappy path, cost creep and route drift.

Only rows that apply need a task, so a system with no multi-turn domain needs no lost-thread task. The step also warns against closing a gap by grading the path, meaning which agent or tool ran, because such a check breaks at the next change.